**I passed `download_dir="/task/downloads"` to `BetaLocalFilePolicy`, but my browser still saves files in its old location. Isn't that what the parameter is for?**

It isn't. In the Anthropic Python SDK's browser toolset (`browser_toolset_20260801`), `download_dir` does not move downloads. It bounds the download paths that the model may see, and it does so only with `expose_download_paths=True`.

Where files are saved is up to your driver, the class you subclass from `BetaAbstractBrowserToolset20260801`. Point the driver at one dedicated download directory, outside every upload root and out of reach of the model's other tools. If the model needs to see where a file was saved, give that directory as `download_dir` and set `expose_download_paths=True` as well. With no `file_policy` at all, download paths stay hidden.